The CIDR `0.0.0.0/0` is the entry to keep out of `upstream.allowed_ips` anywhere except local testing. That setting lists the upstream addresses that an MCP tunnel proxy on Claude Platform (research preview) may dial, and this value turns off the proxy's SSRF (server-side request forgery) protection completely. For a legitimate upstream address outside the RFC1918 private ranges, add the narrowest CIDR that covers it.